**Tool result content can be a string when a call errors**

Code that inspects tool results from `client.beta.messages.tool_runner`, the beta tool runner in the Anthropic Python SDK, cannot assume that `content` is always a list. When a tool call errors, the field holds a plain string rather than content blocks, and there is no image to display. The Claude Cookbook zoom-tool notebook therefore tests the type of each result taken from `runner.generate_tool_call_response()` and passes only lists to its display helper, `show_tool_result()`. The test is an `isinstance` check:

```python
if isinstance(tool_result["content"], list):
    show_tool_result(tool_result["content"], show_text=False)
```